**Getting 429s from the Claude for Government Analytics API. If I create a few more keys and spread the calls across them, does that raise my limit?**

It doesn't, because the limits apply to the organization. An organization can send about 60 requests per minute across all its keys, and four at the same time. A request over either limit returns a 429 error, so a script that runs more than four calls in parallel can hit it while staying under 60 per minute.

When you get a 429 or a 503 with the code `rate_limited`, `too_many_in_flight`, or `reports_unavailable`, read the `Retry-After` header, wait that number of seconds, and try again. Keep your organization's concurrent calls to four or fewer.